**Q: Enterprise Frontier Safeguards: generally available, and already shipping in AWS AI Factories?**

A: Neither part is quite how Anthropic put it. When Anthropic announced Claude via AWS AI Factories, its offering for running Claude in an enterprise's own data center on infrastructure that AWS builds and operates, Enterprise Frontier Safeguards was in public beta. Anthropic's wording was also forward-looking: it said Enterprise Frontier Safeguards will be available. The statement came alongside Anthropic's description of keeping sensitive data on premises, where inference runs entirely on infrastructure in the customer's data center and prompts and outputs stay in the customer's own environment.